At Dmitri's company every credential lives in a central vault that rotates it on a schedule. He does not want to paste a key into a `kubectl` command for the cluster that runs Claude agent sessions.

He does not have to. The `cma-sandboxes` Helm chart, which installs Claude Managed Agents self-hosted sandboxes on Kubernetes, takes only the name of the environment Secret, in the setting `environment.secretName`. The environment key can therefore stay in his vault, under its audit and rotation. Dmitri has the External Secrets Operator, or a tool like it, write a Secret of that name into the sandbox namespace with three keys: `ANTHROPIC_ENVIRONMENT_KEY`, `ANTHROPIC_ENVIRONMENT_ID` and `ANTHROPIC_BASE_URL`. This replaces creating the Secret by hand.

Rotation needs one more step. The dispatcher, the only pod that mounts the Secret, reads the key when it starts, so Dmitri restarts the dispatcher each time the key changes.